**Looking up memory versions from Rust**

There are two ways to read memory versions with the Anthropic Rust SDK, both in beta. A page of versions for a memory store, typed `Page<BetaManagedAgentsMemoryVersion>`, comes from `GET /v1/memory_stores/{memory_store_id}/memory_versions`. Appending `/{memory_version_id}` to that path fetches a single `BetaManagedAgentsMemoryVersion`. The first request is made by `list(MemoryVersionListParams)` and the second by `retrieve(MemoryVersionRetrieveParams)`, both found on `client.beta().memory_stores().memory_versions()`.

```rust
// query is a MemoryVersionListParams
client.beta().memory_stores().memory_versions().list(query).await
// returns Page<BetaManagedAgentsMemoryVersion>
```